**`limit=1` returned two workspace memberships**

*Q: Is this a bug? I called `GET /v1/organizations/service_accounts/{service_account_id}/workspaces` with `limit=1` and got two items in `data`. A limit should be a hard cap.*

That is expected behavior for List Workspaces For Service Account in the Claude API. When the service account has no explicit default-workspace membership, the first page starts with an implicit one, marked `implicit: true`. With `limit=1`, that first page may hold up to 2 entries: the implicit entry plus one explicit membership. The extra entry is there so that a pagination cursor can be derived for the next request. Any test or parser that assumes exactly one item at `limit=1` should allow for two on the first page.